Your Managed Agents server signs agent tokens, but it doesn't serve the public keys at the paths that MCP servers and gateways fetch. Self-hosted Claude Managed Agents deployments therefore publish the keys elsewhere, for instance on a static web host that serves the exported `issuer-files` directory at its root as `application/json`. That location is the agent identity issuer URL. Pick a hostname you can keep, and write the URL in the form `https://agents.example.com`: HTTPS, no path, no trailing slash.